Indexing lag, in Claude Managed Agents (beta), is the gap of about 1-3 seconds between the `session.status_idle` event and the moment the session's output files show up in `client.beta.files.list`. TypeScript code that lists files immediately on that event can receive an empty list, and the remedy is to retry once or twice.

```typescript
import { setTimeout as sleep } from "node:timers/promises";

const list = () =>
  client.beta.files.list({
    scope_id: session.id,
    betas: ["managed-agents-2026-04-01"],
  });

let files = await list();
for (let i = 0; i < 2 && files.data.length === 0; i++) {
  await sleep(1500);
  files = await list();
}
```